**My instrument writes "cells/mL" but the converted Allotrope JSON shows "(cell/mL)". Bug?**

That is expected behavior. Laboratory instruments may write units in different formats, and the allotropy library normalizes them for output in the Allotrope Simple Model (ASM), the JSON-based standard for instrument data. The ASM schema overview in the instrument-data-to-allotrope skill of Anthropic's bio-research plugin lists three mappings: "cells/mL" becomes "(cell/mL)", "%" stays "%", and "nm" stays "nm". Of those three, only the cell density unit changes its spelling. A normalized value appears in ASM like this:

```json
{ "viable-cell-density": {"value": 2.5e6, "unit": "(cell/mL)"} }
```